**How the assistant-ui × Claude Managed Agents quickstart turns events into a chat**

The quickstart in `managed-agents/assistant-ui` of the GitHub repository anthropics/claude-quickstarts is a spreadsheet analyst in a chat window. assistant-ui supplies the frontend, and one Managed Agents session per conversation supplies the backend.

That session is the application's only state. No database, message store or in-memory transcript exists. The sidebar is the result of `sessions.list()`, an old chat is `sessions.events.list()` replayed, and a live chat is the same reducer folding the tail of the event stream. Because the transcript never lived in the app, restarting the dev server mid-conversation and reloading brings it back.

The reducer, in `lib/managed-agents/reducer.ts`, is a single pure function that maps session events to assistant-ui messages. It knows nothing about React or fetch. A question such as "why did the text duplicate" is therefore answered by finding which branch of `applyEvent` handled which event. The unit test, run with `npm test`, folds the golden turn from the wire protocol, and the quickstart's setup guide advises changing the test first when the mapping changes.

Two events illustrate the mapping. When bash needs approval, the session emits `session.status_idle` carrying this value and then waits:

```
stop_reason: { type: "requires_action", event_ids: [...] }
```

From that event the reducer stamps `approval: { id }` onto the tool part, which causes the Allow and Deny buttons to render. No component sets a flag, and a reload with the gate open works because the pending request is in the event log.

The second event, `agent.thinking`, signals that work has started. It does not contain the reasoning, and no `thinking.text` exists to display, so the reducer deliberately renders an empty reasoning part for it.